Customer-managed encryption keys determine whether Anthropic's Compliance API can serve local session transcript content, meaning the content of sessions run on users' machines. In an organization whose key cannot currently be used, requests for that content return 503 Service Unavailable. Listing is not blocked in the same way: session metadata is still listed while the key is unusable.